**Q: Batched screenshot pruning in code?**

Anthropic's article "Best practices for computer and browser use with Claude" (May 13, 2026) gives `prune_old_screenshots`. It records the position of every block of type `image`. With `keep_n + interval` images or fewer, it returns the messages unchanged, which keeps the prefix stable for prompt caching. Above that count, it replaces a batch of older images with a text block reading "[Image omitted]".

```python
def prune_old_screenshots(messages, keep_n=3, interval=25):
    """Replace older screenshots with text placeholders in batches.
    Only prunes when the total count exceeds keep_n + interval, so the
    message prefix stays byte-stable for `interval` turns between prunes."""
    image_positions = [
        (msg_idx, block_idx)
        for msg_idx, msg in enumerate(messages)
        for block_idx, block in enumerate(msg.get("content", []))
        if isinstance(block, dict) and block.get("type") == "image"
    ]
    if len(image_positions) <= keep_n + interval:
        return messages

    to_prune = image_positions[:-keep_n][-interval:]
    for msg_idx, block_idx in to_prune:
        messages[msg_idx]["content"][block_idx] = {
            "type": "text",
            "text": "[Image omitted]",
        }
    return messages
```